A housekeeping job written in Go might need to see which files are stored in the Claude Files API, inspect the metadata of one, download a file and remove another. Each step has its own method in the Claude API Go SDK (version 1.65.0 or newer, without a beta header). Under `client.Files`, the service that also provides `Upload`, those methods are `List`, `GetMetadata`, `Download` and `Delete`.